Tokens, components, states and animations each get a Markdown table in the developer handoff format of Anthropic's design plugin. Their header rows are:

```markdown
| Token | Value | Usage |
| Component | Variant | Props | Notes |
| Element | State | Behavior |
| Element | Trigger | Animation | Duration | Easing |
```

They belong to the sections Design Tokens Used, Components, States and Interactions, and Animation / Motion. The remaining sections are Overview, Layout, Responsive Behavior, Edge Cases and Accessibility Notes. The whole document is the "Handoff Spec", the output template of the `design-handoff` skill in the anthropics/knowledge-work-plugins repository on GitHub.